A one-line date bug in a library's lending system came back from Claude Opus 4.5 as a long diff: neighboring functions were tidied, and docstrings were added throughout the file. The maintainer has to dig for the real fix.

Claude Opus 4.5 and Claude Opus 4.6 tend to overengineer, and Anthropic's sample prompt against that has two rules that cover this case, one on scope and one on documentation:

```text
- Scope: Don't add features, refactor code, or make "improvements" beyond what was
asked. A bug fix doesn't need surrounding code cleaned up. A simple feature doesn't need
extra configurability.

- Documentation: Don't add docstrings, comments, or type annotations to code you didn't
change. Only add comments where the logic isn't self-evident.
```

Added to the prompt, the scope rule targets the unrequested tidying, and the documentation rule targets annotations on code the fix never touched.